### Why a status bar occasionally renders as garbage in Claude Code

Garbled characters that appear now and then in the custom bar at the bottom of Claude Code can come from the script's formatting colliding with other UI updates. Output spread over several lines and decorated with codes runs into rendering trouble more readily than one unformatted line does. The formatting responsible is complex escape sequences, for example ANSI color codes and OSC 8 hyperlinks, printed by the shell script configured under the `statusLine` setting. The problem is occasional and does not occur on every update.